**Which client callbacks give me audio, text and a place to clean up in `@zoom/rtms`?**

The RTMS AI integration examples in the Zoom plugin (anthropics/knowledge-work-plugins) rely on three callbacks of the client created with `new rtms.Client()`:

```javascript
client.onAudioData((buffer, timestamp, metadata) => { /* audio buffers */ });
client.onTranscriptData((buffer, timestamp, metadata) => { /* transcript data */ });
client.onLeave(() => { /* cleanup */ });
```

`onAudioData` hands you audio buffers, which the transcription examples pass to Deepgram, AssemblyAI or Whisper. `onTranscriptData` takes the same three arguments but delivers transcript data, which the summarization example collects. `onLeave` is where cleanup happens, such as closing a transcription connection with `connection.finish()` or `transcriber.close()`, or clearing a timer with `clearInterval(summaryInterval)`.